A wine shop's tasting-note writer has a catch block that compares the caught error's kind directly with a string. The PHP developer wants plain text such as `rate_limit_error` to show on a small status page, and is unsure which expression yields it.

In the Anthropic PHP SDK, a call such as `$client->messages->create(...)` can be wrapped to catch `\Anthropic\Core\Exceptions\APIStatusException`. The exception's `type` property classifies the Claude API error, and the string itself comes from `$e->type?->value`. The expression applies PHP's nullsafe operator `?->` to `type` and then reads `value`, so a null `type` produces null.

```php
try {
    $note = $client->messages->create(
        model: 'claude-opus-5-6',
        maxTokens: 16000,
        messages: [['role' => 'user', 'content' => 'Describe a dry Riesling.']],
    );
} catch (\Anthropic\Core\Exceptions\APIStatusException $e) {
    echo $e->type?->value; // "rate_limit_error", "overloaded_error", etc.
}
```